Not every type in the Anthropic Java SDK follows the builder pattern that most Claude API request and response classes use. Two groups have neither a builder nor `toBuilder()`. For a type that is a union, the way in is a static method on the class, with `ContentBlockParam.ofText()` as one case. For an enum-like type, the developer picks a predefined constant, or calls `of()` when the wanted value has no constant. Choosing a model for a Messages request falls into this second group, through the class `Model`:

```java
.model(Model.CLAUDE_OPUS_5_6)
```